Catalyst by Zoho is, according to its Claude marketplace listing, a full-stack development platform. The listing names four kinds of software that the platform is for building: web applications, APIs, automation workflows, and AI-powered software. This description applies to the Catalyst platform itself, whose services the plugin of the same name lets developers use.